Between site visits, a landscaping contractor often has dirt on her hands and a mix of jobs on her mind: one client needs a two-line answer, and a sales forecast will take all week. She does not want to open a new chat for each one. Claude Duet, Anthropic's app where Claude works as a proactive agent, keeps the exchange in one ongoing thread. She can message it by typing or by voice, so speaking a request works when typing is awkward. Because there is a single thread, a quick reply and a weeklong project both start in the same place. The conversation also runs in the other direction: Claude Duet comes to the user first, bringing up what needs attention instead of waiting to be asked.